Memory writes made by an agent mid-task are local and incremental. After many sessions in Claude Managed Agents, the store can hold repeated entries, entries that disagree with each other, and entries that are no longer current. The tool for this situation produces a reorganized store in which repeats are merged, outdated or contradicted items carry the most recent value, and fresh insights are brought out. That tool is Dreams, a research preview feature of the Claude API.